On Anthropic's commercial products, an organization's use of the Claude apps and its API calls that have nothing to do with Claude Code stay outside the data that it can volunteer for model training and other service improvements. What does get shared is the input and output tokens of Claude Code from the first-party Claude API, and nothing else. This boundary defines what Anthropic receives under the Development Partner Program, which is optional.